# Decision Guide: Sourcing Test Inputs for a Claude Prompt Evaluation

Evaluating a prompt for the Claude API requires an evaluation dataset, meaning the collection of inputs that the prompt will be run against. Every prompt-and-input combination gets its own run, and you analyze what each run produces. Three questions come up when preparing that collection.

**Who writes the inputs?** There are two routes. You can create the dataset by hand, or you can have Claude generate it automatically. Claude Academy's "Building with the Claude API" course names both and then demonstrates the second, using a Python function that asks Claude for the test cases.

**Which model should generate them?** If Claude produces the inputs, the course treats the job as a good opportunity to use a faster model like Haiku. The advice is given for generating test data and names no particular Haiku version. A hand-written dataset needs no model at this step.

**What shape should the data take?** The course's format is the same for either route: a JSON array in which each element is an object with a "task" property. That property describes what Claude is supposed to accomplish. The course's example evaluates a prompt for AWS coding help, so one of its entries reads as follows:

```json
[
  {
    "task": "Create a Python function to extract the AWS account ID from an ARN"
  }
]
```

| Choice | Options in the course |
|---|---|
| Authorship | By hand, or generated by Claude |
| Model for generation | A faster model like Haiku |
| Format | Array of JSON objects with a "task" property |